**Q: We have an eval suite and a new Claude Fable 5.2 deployment. What's a sensible tuning procedure for effort?**

Take `high` as the baseline, since most of the capability gain is already there. Above it, improvements are uneven and vary by task, so run an effort sweep: put your own evals through several levels and compare the results. Move up to `xhigh` for your hardest long-running coding and agentic work, where you have measured a gain. Move down to `medium` or `low` wherever the evals show that quality holds. Don't seed production with values copied from Claude Fable 5.1; let the sweep decide. The same procedure applies to Claude Mythos 5.2.